A homeowners' association board member is following a lawsuit that affects her community, and every filing she reads seems written to persuade her. She wants to know what each side actually argues. The Tahoe Lead Removal Project handled a similar situation in the dispute over lead cables in Lake Tahoe. Anthropic's case study says the team used Claude to review complex and convoluted legal filings from both sides. This let the team understand the arguments and the differences in opinion without having to draw its own conclusions and without being overly influenced by partisan writing. The case study also lists extracting key takeaways from legal filings and environmental reports, without sorting through dozens of pages of legalese, among the project's results with Claude.